**Finding the Primary Owner of a Claude organization**

*Need more seats. No idea who our Primary Owner is. Where do I look?*

Open Settings > Account in Claude. If you belong to a Claude Team or Enterprise organization and aren't sure who holds the Primary Owner role, that is the place to check. Each organization has only one Primary Owner, so there is just one account to find. It might not be a colleague's personal account, because the Primary Owner is allowed to be a service account that isn't tied to an individual. You are looking for the right role, too: provisioning new seats on Team and Enterprise plans is reserved for the Primary Owner.